An onboarding script at a drone-photography startup adjusts each new hire's permissions by editing their saved Claude API login, then goes straight to the next command. The new permissions never seem to apply.

The script is missing a step. Anthropic's `ant` command-line tool stores a login as a profile, and `scope`, the set of OAuth permissions that the profile requests, is one of the config keys that `ant profile set` can edit. Like other profile config edits, it doesn't alter credentials already issued. The new scope set takes effect only after a fresh `ant auth login` under that profile:

```sh
ant profile set scope <value> --profile <name>
ant auth login --profile <name>
ant auth status
```

The last command shows what the active token carries. A privileged scope such as `org:admin` is granted only if the user's role has it.